**What does the `caller` field change for async tools?**

*New to this. Some `tool_use` blocks from the Claude Messages API have a `caller` field that names code execution. My handler marks every slow call as running. Do these need different treatment?*

They do. With programmatic tool calling, Claude can write code that calls your tools, and a `caller` field naming code execution marks a call that this code made. Such a call can't be async. Answer it with a final result, meaning a `tool_result` that doesn't have `status: "running"`.

Have your handler check `caller` before it chooses a running result. Claude's code waits about 4 minutes for the final result. A call that Claude makes directly, outside its code, can still be answered as running and completed later.